`ant auth login` signs you in at a terminal and makes the profile it logged in with the active one. Every login does this. The Anthropic Terraform provider finds the active profile on its own, so no environment variable has to be set for Claude API access. A variable earlier in the credential lookup order, such as `ANTHROPIC_API_KEY`, still wins over the login and should be unset.